Code that already sets `managed-agents-2026-04-01` explicitly needs a replacement, not an addition, when it calls the memory store endpoints of Claude Managed Agents (beta). Listing two betas on such a call, the existing one plus the memory one, gets a `400` response. Remove `managed-agents-2026-04-01` from memory store requests and put `agent-memory-2026-07-22` in its place. Skip this change on Amazon Bedrock, where memory store requests keep `managed-agents-2026-04-01` and the memory header must be left out.